The setup wizard of a log-forwarding connector, sold to small businesses, asks customers to paste a credential so that it can pull events from their Claude organizations. Its help text names only one kind of key, and a customer who holds a different kind writes in to ask whether a new one must be created.

Possibly not. The connector reads the Activity Feed of the Compliance API, which accepts either a Compliance Access Key or an Admin API key. The condition is the same for both: the key must carry the `read:compliance_activities` scope.

The wizard's help text should therefore list both key types and name that scope exactly. It should also tell customers that the Compliance API has to be enabled for their organization. Whichever key is supplied, the connector sends it in the `x-api-key` header of its requests to `/v1/compliance/activities`.